**Writing a command check on a Windows machine**

Ingrid administers inventory databases from a Windows workstation. A colleague on Linux sent her a Bash script that screens the commands of a Claude Code helper before they run, and she wants the same protection on her own machine.

The screening is done by a hook, a command that Claude Code runs at a defined moment, here the `PreToolUse` event that fires before a subagent uses a tool. On Windows, Claude Code hook scripts are written in PowerShell, and the hook entry needs `shell: powershell` added to it.

Ingrid therefore rewrites her colleague's check in PowerShell, points the hook's `command` at the new script, and adds `shell: powershell` to that hook entry. Her script reads the hook input, which Claude Code passes as JSON via stdin, and exits with code 2 when the tool call should be blocked.